**The `ConfigChange` hook event in Claude Code**

`ConfigChange` is a Claude Code hook event that fires when configuration files change during a session. It was added in version 2.1.49, released February 19, 2026. The release named two uses for it: enterprise security auditing, and blocking of settings changes, with the blocking being optional.